**Q: Do I have to let GitHub Actions create pull requests for the review crew's stacked fixes to work? I'd rather not flip that switch.**

You can leave it off. The setting "Allow GitHub Actions to create and approve pull requests", found in the repository's Actions settings, is optional for the pull request review crew (`pr-review-crew` in anthropics/claude-quickstarts). Turning it on lets the crew open the stacked pull request that carries its fixes. It is off by default, and enabling it also lets any workflow approve pull requests.

With the setting off, the crew still pushes the branch holding the fixes. Its comment then links to GitHub's form for opening the pull request, so a person completes that step.